**Q: I learned to read everything once before tagging anything. Does the thematic analysis in Anthropic's synthesize-research skill start the same way?**

Yes. The synthesize-research skill in the product-management plugin describes thematic analysis as the core method for synthesizing qualitative research, and its first step is familiarization: reading through all the data to get a feel for it before coding anything. Coding here means tagging the data with descriptive labels. The six steps are:

1. Familiarization
2. Initial coding
3. Theme development
4. Theme review
5. Theme refinement
6. Report

The last step, report, writes the themes up as findings with supporting evidence.